REVIEW.md in the anthropics/anthropic-cli repository, which holds the `ant` CLI, lists three issues about tests and duplicated logic that reviewers report as Important. A behavior change is reported when it has no test that fails before the change and passes after it. A fix is reported when it is made to one copy of logic that exists more than once. A hand-written list of fields, variants or names that generated code also carries is reported when a missed member would cause a bug and there is no tripwire test.